**Q: How long are my prompts to Claude Fable 5.2 kept? Do I have to delete them myself?**

By default, prompts and model completions are retained for at least 30 days and then deleted automatically. Claude Fable 5.2 is a Covered Model, a model that Anthropic has designated for additional safeguards, and this default applies to every Covered Model on every platform where it is available.

Two exceptions hold off the automatic deletion: the data is subject to a safety investigation, or Anthropic is legally required to maintain it. The 30 days are a minimum. Claude models that aren't designated as Covered Models keep your existing agreement and configured retention settings.